Effort `high` is the ceiling for disabling thinking on Claude Opus 5 in the Claude API. Effort is the parameter that controls how much the model thinks, and thinking itself is on by default for this model. It can be switched off with the setting below only when effort is `high` or lower:

```text
thinking: {"type": "disabled"}
```

Sending that setting in a Claude Opus 5 request whose effort is `xhigh` or `max` returns a 400 error.